# One small test that ends the maintenance window

Designers at an architecture firm are asking when their drawing-checklist assistant will be back. The developer has just started a new release of self-hosted Claude Managed Agents and needs a clear signal before switching the client apps on again.

The check is the same on Kubernetes and Docker Compose: start a session and ask the agent to run a command.

- **The command runs.** Clients can send messages again. Changes that had to wait for the upgrade, such as replacing exposed secrets, can now be finished.
- **The release doesn't start, or the command doesn't run.** The next move is to troubleshoot the upgrade. If the cause can't be fixed, the upgrade gets rolled back.

A rollback might mean restoring the database backup, which loses everything written after it was taken. Here the agent's command runs, so the developer re-enables the clients.